**I'm curious about the backstory. What problem did Solvely's founders set out to fix?**

Richard Zhang, co-founder of Solvely.ai, describes it as a supply challenge in the education system. In Anthropic's case study of the company, his view is that personalized education remains out of reach for most students even though schools spend half their budgets on teaching staff. The gap is widest for students juggling family, work, and their studies. Solvely was founded to address that shortfall. Zhang recognized large language model (LLM) technology as the first real opportunity to provide personalized education at scale, and the company's mission became building AI learning companions that help students develop genuine understanding.